**Freeing quick tool results from the slowest call in a Go program**

Without async tools, Claude receives none of a turn's tool results until the slowest call returns. A Go application avoids that on the Messages API by answering the slow call as running and declaring a tool that Claude can wait on. In the Go SDK, the status is a constant on `anthropic.ToolResultBlockParam`, the wait tool is the `OfWaitTool20261101` variant, and `option.WithMaxRetries` lifts retries to 10.

```go
Status: anthropic.ToolResultBlockParamStatusRunning

{OfWaitTool20261101: &anthropic.WaitTool20261101Param{MaxWaitSeconds: anthropic.Int(600)}}

anthropic.NewClient(option.WithMaxRetries(10))
```